**How long one sample Message Batch took, and when it expired**

Roughly 17 seconds passed between creation and completion for the four-request batch in the Claude Cookbook's October 8, 2024 Message Batches API example, and every one of the four requests succeeded. The batch was created at 00:46:30 UTC on October 8 and ended at 00:46:47. Its expiry was set for 00:46:30 UTC on October 9, a gap of exactly 24 hours from creation. On the batch object from the Python SDK's `client.beta.messages.batches.retrieve`, those three moments appeared as `created_at`, `ended_at` and `expires_at`.